# Decision guide: exclude the command or open a write path?

A tool fails under Claude Code's Bash sandbox, which isolates commands from your filesystem and network. Two settings can help, and they differ in how much access they hand over.

**Choose `sandbox.filesystem.allowWrite` when the tool only needs to write somewhere specific.** The command remains sandboxed and gains that location:

```json
{
  "sandbox": {
    "enabled": true,
    "filesystem": {
      "allowWrite": ["/tmp/build"]
    }
  }
}
```

**Choose `sandbox.excludedCommands` when the tool doesn't work under the sandbox.** This array of command patterns is unset by default, so nothing is excluded until you add entries:

```json
{
  "sandbox": {
    "excludedCommands": ["docker compose *"]
  }
}
```

An excluded command still passes through the regular permission flow, but the list isn't a security boundary. The command can run unsandboxed and reach the same files, credentials, and hosts that you can.

**If you exclude, decide how wide the pattern should be.** Write each entry the way you would write the content of a `Bash(...)` permission rule, as an exact command, a prefix like `docker *`, or a wildcard pattern. An entry with no wildcard matches exactly, which means `docker` matches `docker` alone and none of its subcommands.

**Don't expect `git *` to free every Git call.** Claude Code can keep `git clone`, `git init`, `git worktree add`, `git worktree move`, and `git bundle create` sandboxed when a path argument is absolute, begins with `~`, or includes a `..` segment. With a `git *` entry, `git clone <url> vendor/lib` leaves the sandbox while `git clone <url> ~/tools` does not. A clone writes a full tree of files, which may be executable, at whatever destination it is given.